An auditor reviewing a client's books types "show me the reconciliation gaps" into Claude Code, forgetting that she needs figures for a past quarter-end rather than for the current day.

The date matters because TRES Finance reconciliation queries are scoped to one specific date through the `endDate` parameter. For that reason the tres-recon-gaps skill in the TRES Finance plugin tells Claude to settle the target date before fetching any data. When the user states a date, Claude uses it. When no date is given, Claude assumes today and says so: "I'll fetch reconciliation gaps for today (YYYY-MM-DD). Let me know if you want a different date."

That message gives her the chance to name the quarter-end instead. The skill uses ISO format, `YYYY-MM-DD`, throughout.